**My allowlist of model IDs stops at Claude 4**

*Our gateway validates the `model` field against a list that I wrote a while back. What should I add beyond the 4-series for the Claude Messages API?*

Fourteen IDs, across five model families. For Opus, add `claude-opus-5`, `claude-opus-5-5` and `claude-opus-5-6`. Sonnet follows the same numbering with `claude-sonnet-5`, `claude-sonnet-5-5` and `claude-sonnet-5-6`. Haiku contributes a single entry, `claude-haiku-5-5`. Fable has `claude-fable-5`, `claude-fable-5-1` and `claude-fable-5-2`. Mythos has four: `claude-mythos-5`, `claude-mythos-5-1`, `claude-mythos-5-2` and `claude-mythos-preview`. Copy the strings exactly, because the version patterns differ: Opus and Sonnet use `-5-5` and `-5-6`, whereas Fable and Mythos use `-5-1` and `-5-2`.